Once per 50k band, and again before running a plan approved late: these are the moments at which one Claude marketplace plugin asks Claude for a handoff, the document that a new Claude Code session uses to continue work without the earlier conversation. The request is tied to the context passing a token threshold. This behavior belongs to the plugin named Long Session, as its listing describes it.